**I'm new to the Jira API and have been asked to script project setup. What do I send to make a project, and how do I see its statuses and roles afterwards?**

A Jira Cloud project is created with `POST /rest/api/3/project`. The body, as documented in the jira-api skill of Anthropic's claude-tag-plugins repository, has `key`, `name`, `projectTypeKey`, `projectTemplateKey`, `leadAccountId` and `description`. The `projectTypeKey` field takes one of three values: `software`, `business` or `service_desk`.

Once the project exists, `GET /rest/api/3/project/{keyOrId}/statuses` lists its statuses, given per issue type. For roles, call `GET /rest/api/3/project/{keyOrId}/role`. Each role in that response maps to a URL for the role's members. In both paths, `{keyOrId}` is the project's key or its ID.